An analyst is comparing two acquisition candidates. One charges a flat yearly fee, and the other takes a cut of every payment it processes. He suspects the same yardsticks will not fit both. The unit-economics skill in the private-equity plugin of Anthropic's anthropics/financial-services repository agrees: its first step tells Claude to identify the target's revenue model and tailor the analysis to it.

- SaaS or subscription: annual recurring revenue (ARR), net retention and cohorts.
- Recurring services: contract value, renewal rates and upsell.
- Transaction or usage-based: revenue per transaction, volume trends and take rate.
- Hybrid: a breakdown by revenue stream.

The flat-fee company falls in the first group and the payments company in the third. For usage-based models, the skill says to focus on consumption trends and expansion patterns rather than traditional ARR metrics.